An on-call developer wrote a script that pages the team whenever Cowork's monitoring export seems to lose its destination. It fired at 2 a.m. because an admin had cleared the export headers and the endpoint fields came back null, although the endpoint was still in place.

The script misreads `org_cowork_otlp_settings_updated`, the Claude Compliance API activity for updates to Cowork's OpenTelemetry export settings. Every `previous_otlp_*` and `new_otlp_*` field (endpoint, protocol, resource attributes and content capture) is null in two cases: the setting is unset, or this update did not modify it.

```json
{
  "type": "org_cowork_otlp_settings_updated",
  "previous_otlp_endpoint": null,
  "new_otlp_endpoint": null,
  "otlp_headers_change": "cleared"
}
```

Null alone therefore does not show that a setting is unset. To catch a removed destination, the script should test whether `new_otlp_endpoint` is an empty string, which means the endpoint was cleared.